For a look that feels inviting and sophisticated, built on rich, warm colors of autumn, the theme-factory skill in Anthropic's GitHub repository anthropics/skills offers a matching theme. A skill is a self-contained folder of instructions and resources that Claude loads for a particular kind of task, and theme-factory keeps this theme in its `themes` folder. The autumnal theme is named Golden Hour, and its file path is `skills/theme-factory/themes/golden-hour.md`.